**Q: My trick on Claude Haiku 4.5 was to end the conversation with a partial assistant message so the model would continue from it. Does that carry over to Claude Haiku 5.5?**

It doesn't. That technique is called assistant message prefill: you write the start of the assistant's reply as the last entry in `messages`. Claude Haiku 5.5 returns an error for it, a breaking change from Claude Haiku 4.5. In requests to Claude Haiku 5.5, the final item in the `messages` array has to be a user turn. Check each place your Claude API code appends a trailing assistant message, remove it, and confirm that the user's turn is the last thing sent.